A fitness-coaching app stores each member's conversation as a message thread. A product manager proposes turning on backup models only for turns that look likely to be declined.

Server-side fallback, the beta Claude API feature (header `server-side-fallback-2026-07-01`) that retries safety-classifier refusals, doesn't work turn by turn in a thread. The `fallbacks` field goes on every request of a thread or on none, so the app decides when the thread begins. Two further behaviors apply: a turn written by a fallback model isn't stored, and the API might skip a fallback model.

The app's workout planner uses the tool runner, which works with `fallbacks` when it isn't streaming. A stream can fail after a fallback, so the planner runs without streaming.